**Q: Total newcomer here! I'd love to get involved with one of the MCP groups. Where do I even start?**

The steps are the same for a working group or an interest group in the Model Context Protocol (MCP) project. Look at the group's charter, which names its Discord channel, and join that channel. Find the group's call on meet.modelcontextprotocol.io and attend it. Follow the group's agenda and notes thread as well. The quickest way in is to volunteer for practical work: offer to take notes, prepare an agenda or facilitate a call. From there you can share your use cases in discussions of Specification Enhancement Proposals (SEPs), and pick up working group deliverables once you feel ready.